`lib/managed-agents/reducer.ts` is the file that joins Claude Managed Agents to assistant-ui in the assistant-ui quickstart of Anthropic's claude-quickstarts repository. It is a pure function from a session's event log to assistant-ui's message model, folding every event into a `ThreadMessageLike[]` array. The quickstart runs this one function over both stored history and the live event stream, which means an old chat and a running chat can never render differently.